To receive events from the Zoom Video SDK on Windows, such as a session being joined or a chat message arriving, a C++ application implements a callback class and hands it to the SDK object. The registration call is `IZoomVideoSDK::addListener`, and the type it accepts is `IZoomVideoSDKDelegate`. According to the Windows API reference shipped in the partner-built Zoom plugin (Anthropic's knowledge-work-plugins repository on GitHub), all methods of that interface return `void` and are pure virtual, marked `= 0`.

```cpp
virtual void addListener(IZoomVideoSDKDelegate* listener) = 0;
```